**Q: If my FHIR Patient search returns a page of 10 results, I set the Bundle's `total` to 10, the length of the page, don't I?**

That isn't how the Python example in the fhir-developer skill's pagination reference handles it. The skill belongs to Anthropic's Claude for Healthcare plugin, and its example is an async `@app.get("/Patient")` handler named `search_patients`, with parameters `name`, `_count` (results per page, default 10) and `_offset` (starting index, default 0):

```python
@app.get("/Patient")
async def search_patients(
    name: str = None,
    _count: int = 10,
    _offset: int = 0
):
```

In the Bundle that it returns, `total` comes from a separate count query rather than from the page size:

```python
"total": db.count_patients(name=name),
```

The count receives only the `name` filter, not `_count` or `_offset`.